Files under `/workspace` live on the session's volume, and a self-hosted Claude Managed Agents server removes that volume when the session is archived. Take your copies ahead of that step. Timing matters in one more way, since the server can turn down an archive request for a session whose status is still `running`. Let the session move out of `running`, save the files you want, and then archive it.